**Q: Which tools in the Lena plugin by Extuitive deal with uploading creative?**

The Claude marketplace listing for Lena includes these upload-related tools:

- `create_upload_batch`
- `complete_upload`
- `create_upload_share_link`
- `get_upload_share_link`
- `get_upload_content`
- `group_aspect_ratio_variants`

The names line up with features that the listing describes. Lena supports bulk-uploading ad creative, it lets you send one-time upload links to clients and production partners, and it can group multiple aspect ratios of the same creative into one ad. Two of the six names refer to share links, one beginning with "create" and one with "get". Uploaded files land in your shared library and Meta ad account, according to the listing.